**Remove Slack Channel (Claude API, Claude Tag)**

Remove Slack Channel is a beta organization endpoint of the Claude API. It takes one Slack channel out of Claude Tag and is called with the DELETE method:

```
DELETE /v1/organizations/claude_tag/slack_channels/{id}
```

The `{id}` segment is the channel's identifier, which starts with `slch_`. The operation is permanent. The settings, sessions, memory and other Claude Tag data that it deletes for the channel cannot be restored afterward.